**What a shopping agent can put on screen without an extension**

Products, a comparison, a plan, a guide, an order's status, the cart, suggestion chips and a disclosure each have a ready-made UI component in the shopping agent of the anthropics/commerce-agents repo. The model reaches them by calling tools named `present_products`, `present_comparison`, `present_plan`, `present_guide`, `present_order_status`, `checkout`, `present_suggestions` and `present_disclosure`, the last of which exists only with `enable_disclosures`. These eight tools are the shopping role's built-in presentation components, and the file to open for them is `shopping_agent/enrichment.py`.